**My script creates Workspaces through the Claude API, and several different failures all come back as 400. How do I tell them apart?**

Read `error.details.error_code` in the response body. The Create Workspace endpoint (`POST /v1/organizations/workspaces`) puts its endpoint-specific error codes in that field, and the HTTP status alone won't separate them. Six codes share status 400: `access_transparency_required`, `external_key_validation_failed`, `external_key_validation_timed_out`, `key_profile_mismatch`, `user_profile_not_found` and `workspace_policy_violation`. The other three are `sandbox_egress_restricted` (403), `external_key_changed` (409) and `workspace_created_incomplete` (503).

Keep a fallback branch in your handler as well. Like any Claude API method, Create Workspace can also return the general HTTP errors, in addition to these nine codes.